No Owner action is called for when a tunneled MCP server's connector in Claude Enterprise already exists without **Tunnel OAuth configuration**, the setting that stores OAuth URLs. Allow 5 minutes after editing the metadata documents, and the next sign-in makes Claude read them again. An Owner steps in for two other cases: adding a missing connector with the setting off, or removing and re-adding one that has it on, which requires members to connect again. These cases make up the last step of publishing split metadata.